**Q: I started a Claude Code session in the cloud, and now I'm at my desk and want to carry on in my terminal. Do I have to start over and paste in the context?**

No. Claude Code can teleport the session, which means continuing a cloud session on your own machine. From your shell, run:

```
claude --teleport
```

If you are already inside a Claude Code session, use the slash command instead:

```
/teleport
```

Both forms continue the cloud session on your machine, so you can switch contexts between local and cloud sessions. For the opposite direction, the `&` command sends a session to the cloud.